Safe repeat calls protect against an uncommon behavior in async tools on the Claude Messages API. Normally Claude uses the late result, the `tool_result` sent after a call was first answered with `status: "running"`. In rare cases it doesn't, and calls the same tool a second time. Where another run would cost money or change something, the application should avoid starting the work again. It can return the job that is already running, or that job's stored result.